Standard tool use on the Claude API treats every tool call as a round trip. Claude calls a tool, the result lands in Claude's context, Claude reasons about the result, and then it calls the next tool. A task with three sequential actions (read a profile, look up orders, check inventory) therefore needs three round trips. Each trip adds latency and tokens, and most of the intermediate data is never needed again.